**Q: I'm new to mixing C# and C++ and I keep losing track. In a WinForms app built on the Zoom Video SDK, what does each layer actually handle?**

Each of the three layers works with its own kind of data, according to the Windows UI integration guide in the Zoom plugin (anthropics/knowledge-work-plugins). At the bottom, the native SDK (`videosdk.dll`) delivers callbacks and raw video frames of type `YUVRawDataI420`. In the middle, the C++/CLI wrapper `ZoomSDKManager` uses `gcroot<T^>`, a handle that lets native code keep a reference to a managed object, and it converts YUV frames to RGB. At the top, the C# form (`MainForm.cs`) consumes events and `Bitmap^` objects. A frame therefore enters as `YUVRawDataI420` in a callback and reaches the form as a bitmap carried by an event.